A developer building a voice assistant for delivery drivers sends a weather question with a lookup function attached. The reply contains no forecast, and she needs to recognize when Claude is asking her code to run something.

The Claude Messages API signals this in two ways. When Claude calls a client tool, meaning a function your code runs, the response has a `stop_reason` of `tool_use` and one or more `tool_use` content blocks:

```json
{
  "role": "assistant",
  "content": [
    {
      "type": "tool_use",
      "id": "toolu_01A09q90qw90lq917835lq9",
      "name": "get_weather",
      "input": { "location": "San Francisco, CA" }
    }
  ]
}
```

Each block has three fields to read. `id` is a unique identifier for that particular block, `name` is the tool being used, and `input` is an object holding the input passed to the tool. Since a response can carry several such blocks, her code should loop over `content` and handle all of them.